Kicking off sign-in with Claude falls to a route that the developer hosts on their back end, and the button simply links to it. After copying Anthropic's sample in the Claude Platform OAuth beta (prerelease, subject to change), the developer checks that the anchor's `href` matches that route:

```html
<a class="claude-button" href="/auth/claude">
```

The value that the sign-in button sample uses to represent the route is `/auth/claude`.